A Claude Code session can still send telemetry after an administrator has disabled it from the claude.ai console. This happens when the opt-out exists only in server-managed settings and the session skips them, as when the developer's shell or user settings define a custom `ANTHROPIC_BASE_URL`. The fix is a second delivery route to the machine itself, either MDM or a `managed-settings.json` file, carrying the same `DISABLE_TELEMETRY` variable:

```json
{ "env": { "DISABLE_TELEMETRY": "1" } }
```